An undefined media stream is the result of asking for it too early, and the Zoom plugin's guide to the Zoom Video SDK for Web labels this "THE #1 MISTAKE". No stream exists until the session join has finished, so the singleton client has to await `join()` first and hand over the stream through `client.getMediaStream()` afterward. The ordering to avoid looks like this:

```javascript
// WRONG - stream will be undefined!
const stream = client.getMediaStream();
await client.join(...);
```